`too_many_listed_tag_values` is an HTTP 400 error code from Add Project Tag Value, the Claude Admin API endpoint that adds a value to a project tag key's list. It means the key already holds the maximum number of active values on its list. Values have to be archived in claude.ai's settings before another can be added. The Admin API for project tags is in beta for eligible Claude Enterprise organizations.